**`events.send` in a chat client with async tools**

`events.send` delivers events, including the user's messages, to a Claude Managed Agents session; in the Python SDK it is `client.beta.sessions.events.send`. When the session has async tools, the agent can answer messages while its tool calls run. A chat client should therefore call `events.send` for each message at once, even with calls still open, and should read the user's input outside the loop that reads the event stream.